The process-optimization skill in Anthropic's Operations plugin lists its triggers in the `description` field at the top of its SKILL.md file. Five phrases are named there, followed by a broader condition covering any user who describes an inefficient process they want to fix:

```yaml
name: process-optimization
description: Analyze and improve business processes. Trigger with "this process is slow", "how can we improve", "streamline this workflow", "too many steps", "bottleneck", or when the user describes an inefficient process they want to fix.
```